**Q: I was poking at a finished session from the Linear × Claude Managed Agents bridge quickstart and noticed `linear_route_sig` had disappeared from its metadata. Is something wiping it, and why would it?**

The bridge removes it on purpose, because that route signature is single-use. Even a properly signed session can be sent another message by anyone with credentials for the Anthropic workspace, and the session's next idle would then post their text into the Linear issue. To prevent this, once the bridge has delivered the reply, or decided it never will, it deletes `linear_route_sig` from the metadata, and later idle events for that session are refused. A retryable failure is treated differently: the signature stays in place so the retried delivery can still verify.